A developer is adding a formula-debugging helper to a spreadsheet product. His organization already uses Claude under zero data retention (ZDR), and he has held back from letting Claude reason at length before answering because he doesn't know whether that arrangement covers it.

The feature in question is thinking, which lets Claude work through a problem before it answers and keeps that work apart from the answer. Thinking is eligible for zero data retention. One condition comes with that status: restrictions apply to Covered Models, a category named in Anthropic's data handling terms for this feature.

The eligibility applies to `/v1/messages` requests that use the `thinking` field. His next step is to check whether the model behind the helper is a Covered Model and, if it is, which restrictions apply before he treats the requests as ZDR eligible.